A science journalist testing an extraction pipeline notices that the output says "National Aeronautics and Space Administration" where she expected the short name of the agency. She worries that the scorer will mark a correct answer wrong because the spelling differs.

The knowledge graph evaluation in Anthropic's claude-cookbooks repository handles this through canonicalization, which reduces each name to a standard form before comparing. It lowercases the name and maps known surface-form variants, meaning different ways of writing the same thing, through `data/alias_map.json`. That is how "National Aeronautics and Space Administration" becomes "nasa".

An extracted entity counts as a true positive, a correct hit, if its canonicalized name matches a gold entity in the same document. Gold entities are the hand-labeled reference answers. Two conditions matter: the match must be within the same document, and the alias map covers known variants.